**Specification: retry policy for workspace rate limit updates**

This policy governs a wrapper around Set Workspace Rate Limits, the endpoint in Claude Platform's Rate Limits API (Admin API) that writes a workspace's overrides. A request carries a `limits` array of `{type, value}` entries, where an integer sets an override and `null` clears it. The endpoint isn't available on Claude Platform on AWS.

| Outcome | Meaning | Wrapper action |
|---|---|---|
| 400 | The request is invalid or the workspace is archived | Report it and fix the input |
| 404 | The workspace isn't found, or `rate_limit_id` names a group that the workspace can't use | Look up the IDs again |
| Error after validation passed | Some entries may already be applied | Resend the same request |

**Validation failures.** The whole body is checked before anything changes, so one bad entry yields a 400 and the valid entries beside it aren't applied either. The wrapper catches two mistakes locally. On a `batch` group, only `requests_per_minute` can be set, and `enqueued_batch_requests` returns a 400 even though list responses can show it. On a `web_search` group, only `tool_uses_per_second` can be set. The local check is looser for `null` values, because any settable limiter type can be cleared on any `model_group`, `web_search`, or `batch` group.

**Failures while applying.** Valid entries are applied one at a time, and those ahead of a failing entry remain in place. Resending is safe because every entry sets or clears an absolute value. One caveat goes in the operator log: a resend replaces whatever someone else changed in between on the limiter types that the request names.